**How do I make stale thinking blocks fail loudly on the Claude API?**

Set `thinking.block_binding.prefix_mismatch_behavior` to `"error"` and send the beta header `thinking-binding-controls-2026-08-01`. The setting governs the prefix check on models with preserved thinking, which fails a thinking block when `system`, `tools`, or an earlier message changed after Claude produced it. With `"error"`, the API rejects such a request with a 400 error, and the error names the first invalid block. This is useful on Claude Fable 5.1, Claude Opus 5.5, Claude Sonnet 5.5, and Claude Haiku 5.5, where an unset value might yield no error at all. Include it on every request, with thinking on, so each failure surfaces as a 400.